A folder's settings and MCP servers stay unused when the user says no to a trust prompt that appears ahead of the first session in an untrusted folder. Watching a Bash or PowerShell command's output as it runs also became possible, since the chat shows it beneath the card for that command. Both additions arrived with Claude Code 2.1.323, in the VS Code extension.